Lena recently joined a logistics company as a backend engineer. She likes talking through a bug aloud, so she tries to speak a prompt to Claude Code in VS Code. The editor shows `Voice dictation is turned off by your organization`. She checks her microphone and considers reinstalling the extension.

The wording points away from her hardware. Voice dictation, the feature for speaking to Claude Code instead of typing, has been turned off by the organization she belongs to. The step Claude Code gives for this VS Code message is to contact an administrator: Lena asks hers whether voice dictation is available for their organization.

Her note can be short. She quotes the message exactly, says that it appeared in Claude Code in VS Code, and asks whether the feature is available. Meanwhile she types her prompts.